After a month of chasing connection failures and name-lookup errors, a site reliability engineer wants to hear how other AI companies rate the platform underneath their products. Augment Code's CTO and co-founder, Igor Ostrovsky, gave his view in Anthropic's case study on the company: “Google’s core cloud services are stable—no networking or DNS issues. With Google Cloud, we can adapt quickly to changes.” DNS is the system that resolves names to network addresses. Infrastructure reliability was among the three main reasons Augment selected Claude on Google Cloud, alongside code understanding and security. The case study also says Augment's implementation uses several Google Cloud services for model experimentation. The stability claim is Ostrovsky's report of Augment's experience.